32000 Hz is the typical sample rate of raw Zoom meeting audio, according to the Zoom plugin's Linux transcription bot guide in anthropics/knowledge-work-plugins, and the channel count is either 1 (mono) or 2 (stereo). A bot reads the rate with `GetSampleRate()` and the count with `GetChannelNum()`. For the audio itself it calls `GetBuffer()`, which yields a `char*`, and `GetBufferLen()`, which reports how long that buffer is. All four methods belong to the Meeting SDK type passed into the audio callbacks, `AudioRawData`.

```cpp
void onMixedAudioRawDataReceived(AudioRawData* data) override {
    uint32_t sample_rate = data->GetSampleRate();  // Typically 32000 Hz
```